Approval from the user remains necessary before a Claude for Manufacturing skill changes any data, because calculating a number and applying a correction are separate acts. Likewise, a value that the skill cannot read is not estimated: it is flagged as unreadable, and its row in the figures block (the table of reported numbers) explains why. Anthropic lists both points among the things unaffected by the plugin's computed-figures rule, under the heading "What this does not change" in `computed-figures.md`.